The **Encryption key** setting on the Claude Console's Data retention page attaches a customer-managed encryption key (CMEK) to a Claude Platform workspace. Pick the workspace from the dropdown at the top, select the key under **Encryption key**, and click **Save**. Tick the checkbox stating that you have read the CMEK documentation, then click **Confirm**. The Console responds with **Workspace settings updated.** Attaching can't be undone.